The Okta service application and the Okta authorization server are the two things configured on the Okta side of Workload Identity Federation with the Claude API. The application is created in the Okta Admin Console as an app integration of type **API Services** (OIDC, machine-to-machine), and its generated Client ID must be noted. The server, either the default one or a newly created custom one, receives an audience, a scope, an access policy and any custom claims to match on. Exact navigation varies with the Okta org configuration and admin console version.